Marcus freelanced for years with his own login, then joined a bank. On his work setup, Claude Code won't accept the way he usually connects, and he keeps retrying. Depending on the policy, he could see any of these:

```
Your organization's managed settings allow Claude Code to use: <providers>
Your organization's managed settings allow Claude Code to use no API provider at all
Your organization's managed settings (allowedProviders) leave no sign-in you can use here
```

Managed settings, which an organization sets for Claude Code, can restrict the API providers that it may use. The first message lists the permitted ones in place of `<providers>`. The second means that none is permitted. The third names the `allowedProviders` setting, which has left him without a usable sign-in. In each case the organization's restriction is the cause, so Marcus compares his sign-in against what it allows.